Amara triages vulnerability tickets for a fintech team. One automated sender opens tickets for projects she has never heard of, while another seems to report on a single project. She wants to know how far each one reaches.

Both senders are Claude Code Security outbound webhooks, and the `claude_code_security_webhook_created` activity in the Claude Compliance API feed (`GET /v1/compliance/activities`) answers her question. Its optional `scope` field says which scan projects in its workspace the webhook covers:

- `"single_project"`: the project named in `scan_project_id`, shared or private
- `"organization_shared_projects"`: any project while it is shared with the organization
- `"all"`: any project, shared or private
- `"unspecified"`

Records written before the field was introduced have no `scope`. If Amara finds it missing on an older record, the absence says nothing about coverage, and she shouldn't read it as any of these values.